Restaurant owners upload menus to a small web tool that rewrites dish descriptions with the Claude API. The tool stores the new text and nothing else, so its developer cannot tell whether last month's prompt trim saved anything.

The first change to make is logging `response.usage` for every call. It counts as a free win, the class of change that does not lower output quality, and it goes in as its own diff.

From then on the log is the measurement channel for every later cost lever. When the developer adds prompt caching or shortens outputs, the recorded usage from before and after shows the effect, even without access to the organization's usage and cost reports.